Sorting the grassroots Model Context Protocol (MCP) groups meant deciding which were about shared interests and which were about deliverables. On the deliverables side, search-tools (tool-filtering) was mapped to a Working Group, and so was model-awareness, with a proposal requested to start. On the discussion side, ui was mapped to an Interest Group, as were hosting and enterprise, each also with a proposal requested first. This mapping of the Community Working Groups was suggested in SEP-1302, created on 2025-08-05 and preserved as a Final historical record.